**Filling in this line of the sample KMS key policy for Claude Platform on AWS and I'm stuck. Do I generate a UUID myself?**

```json
"kms:EncryptionContext:anthropic:compartment_uuid": ["<COMPARTMENT_UUID>"]
```

No, the value already exists. In the sample policy for customer-managed encryption keys (CMEK), `<COMPARTMENT_UUID>` stands for the compartment ID of the workspace that will use the key, and you look it up in one of two ways.

In the Claude Console, open the [Data retention](https://platform.claude.com/data-controls/retention) page, choose the workspace in the dropdown at the top, and copy the **Compartment ID** shown under **Encryption key**. Through the API, call the Get Workspace endpoint and read `compartment_id` from the response.